**Messages from Claude during a Cowork task**

Messages from Claude in the middle of a Cowork task were added in Claude Desktop v7.37095.0 (2026-11-24) for third-party (3P) deployments, on supported models. In that release, Claude didn't send these messages where the `otlpContentCapture` setting included `userPrompts`, `assistantResponses` or `toolDetails`. A later release changed Cowork tasks with those values so that Claude could send messages during them.